**Minimal frontmatter in SKILL.md**

Minimal frontmatter is one of the Claude Cookbook's performance strategies for custom skills, the expertise packages you build for Claude. The frontmatter is the metadata block at the top of a skill's SKILL.md file, and it includes the `name` and `description` fields. Keeping it small makes skill discovery faster. The Cookbook gives the sizes as 64 characters for `name` and 1024 characters for `description`.